Hundreds of calls in a legal-glossary website's backend are written against the OpenAI SDK. The developer wants to try Claude on them without first learning a different client.

Anthropic's OpenAI SDK compatibility fits, since it lets code use Claude through the OpenAI SDK surface. It belongs to Anthropic's libraries and integrations: packages and compatibility layers that expose Claude through another framework's API surface rather than the Messages API directly. Another member of the group is Apple Foundation Models, a Swift package for Apple's `LanguageModelSession` API, which would matter if the glossary gained a Swift app built on that API.

These integrations are not general-purpose Messages API clients. If the developer wants to work with the Messages API itself, the right tool is one of Anthropic's client SDKs, such as the Python or TypeScript SDK.